To save time, Viktor reused his app's logged-in HTTP session to download the little pictures that connected servers show beside their tools. Reading the network log, he finds cookies and a bearer token attached to those downloads, and one of them went to a domain unrelated to the server.

Both behaviors break the rules for `icons`, the visual identifiers that servers expose, in the Model Context Protocol (MCP) specification, version 2026-07-28. Consumers of icon metadata must fetch icons without credentials: no cookies, no `Authorization` headers and no client credentials. They must also verify that icon URIs are from the same origin as the server, which minimizes the risk of exposing data or tracking information to third parties.

Viktor needs a separate fetch path that attaches no credentials, plus an origin comparison between each icon's `src` URL and the server before any download.